**A reader's path through an html-plan page, in order**

The html-plan plugin produces a single HTML page that presents a plan as a tree of claims. A reader meets its parts in roughly this sequence.

**First, the header.** After the `h1` comes the size of the proposed change. The author wrote `<doc-changes new="5" changed="4" deleted="1"></doc-changes>`, and the reader sees "Proposed · 10 files · +5 new · ~4 changed · −1 deleted", like a diff stat. It counts files only.

**Next, the closed tree.** The `doc-plan` element defaults to `open="0"`, and the plugin's blocks reference advises keeping that value, so every claim is closed and the level-1 claims form a list. Each closed parent shows a count of decisions. Other values exist: `open` goes up to `3`, and `open="needs"` opens only the paths to decisions.

**Then, a tap.** Tapping a numbered claim opens it along with every claim beneath it. Inside, the claim's paragraph comes first, then one exhibit, then any `doc-ask` or `doc-note`, then child claims. Parents stay pinned while the reader scrolls.

**Possibly, a lifecycle.** Where the exhibit is a `doc-machine`, the reader sees a state diagram, one line on the current state and the screen from that state's `<div data-state="…">`. A tap on another state moves there and lights the arrows that leave it. Content such as `<div data-if="msg=failed">…</div>` appears only in the matching state.

**At any point, a comment.** Every claim has a comment button, and code lines, call rows, arrows, `data-ref` elements in mockups, quotes, notes and list items accept comments too. The author writes nothing extra to enable that.